**Some of our developers use Claude Code outside Claude Desktop. Does Anthropic track when it pulls our settings?**

Only when two things are both true in your Enterprise Admin Console deployment: you allow those users to sign in from Claude Code, and the **Report desktop usage to this organization** switch on the **Telemetry & updates** page is on. The sign-in and the switch are each off by default.

Under those conditions, Anthropic records settings downloads by Claude Code outside Claude Desktop, storing the user's Claude account ID, the time, and the Claude Code version. Each record is kept for 365 days, and the records can be deleted.